A child thread in a Claude Managed Agents (beta) multiagent session can go from waiting on tool calls to `session.thread_status_idle` with `stop_reason: end_turn` without the model producing anything in between. In that case each outstanding call has been closed as an error, with the result text `"Tool execution was interrupted before completion. Please retry."` This sequence is what a `user.interrupt` does to a child thread blocked on `requires_action`. It does not describe a thread of a dynamic workflow run, for which separate interrupt rules apply.